Having inherited an unfamiliar Rails application, Owen is staring at an empty file, unsure how to describe a project he barely knows to his coding assistant.

The `/init` command in Claude Code produces the first draft. It generates a starting CLAUDE.md, the markdown instruction file Claude reads at the start of every session:

```
/init
```

Claude analyzes the codebase and creates a file with the build commands, test instructions and project conventions it discovers. Running it is safe in a repository that already has instructions: if a CLAUDE.md exists, `/init` suggests improvements rather than overwriting it.

The result is a starting point. Owen refines it afterward by adding instructions Claude wouldn't discover on its own, such as what the previous maintainers told him at handover.